`managed-agents-2026-04-01` is the beta header for Claude Managed Agents, a feature whose status is beta. Its data retention terms are worth knowing before you build on it. Managed Agents is not eligible for Zero Data Retention (ZDR), with a single exception: self-hosted Managed Agents under Legacy ZDR. Sessions in Managed Agents are stateful resources, and each session's transcript persists until you delete it.